Several students on a special education co-teacher's caseload lose track when a history lesson is all talk, so he wants something concrete on their handout and the same item in his own plan. The `k12-lesson-plan-creation` skill, included with Claude for Teachers, requires this of every social studies lesson.

Claude must include at least one visual scaffold that appears concretely on the student page. It can be the `source_card` excerpts themselves, which reproduce passages of public-domain text, a `fill_table` evidence organizer, or a timeline. The scaffold is registered in `shared` and pulled in via `from_shared`. The purpose of that arrangement is for the same scaffold to appear in the lesson plan too, with the teacher-facing rationale beside it, so he can read why it is there while looking at what his students see.